After looking up an Anthropic cloud or self-hosted environment in Terraform, a configuration can read its identity (`id`, `name`, `description`), its user-provided `metadata`, its visibility (`scope`), its setup (`config`) and three timestamps (`created_at`, `updated_at`, `archived_at`). Those nine values make up the complete set of top-level read-only attributes on `anthropic_beta_environment`, a data source in the public beta Anthropic Terraform provider, `anthropics/anthropic`.